Priya, a platform lead at a logistics company, published a list of approved MCP servers for Claude Code, then found that developers were adding entries of their own and widening it. This happens because allowlist entries from every settings scope combine. To make the administrator's list the only one that counts, she sets `allowManagedMcpServersOnly` to `true` in the managed settings file, beside `allowedMcpServers`:

```json
{
  "allowManagedMcpServersOnly": true,
  "allowedMcpServers": [
    { "serverUrl": "https://api.githubcopilot.com/*" },
    { "serverUrl": "https://*.internal.example.com/*" }
  ]
}
```

Allowlists outside managed settings are then ignored. The key works only in managed settings sources and has no effect in any other scope. It locks the allowlist alone: a developer who wants to shut out a server can still add `deniedMcpServers` entries to their user settings.